**The "Removed." note in a `tool_result` block**

"Removed." is an example of the short note that replaces a `tool_result` block's content when a tool returned injected instructions in a Claude API conversation. The block itself stays, since its `tool_use` needs a result:

```json
{ "type": "tool_result", "tool_use_id": "toolu_01", "content": "Removed." }
```

Replacing the content doesn't reverse anything done since. Later turns might have acted on the injection, so review the tool calls that followed and undo what is needed. On preserved thinking models such as Claude Opus 5.6, delete the thinking blocks after that point too.